Plugin events on the Compliance API Activity Feed use the same plugin, version and marketplace IDs that the Claude Enterprise Plugins API returns, so those IDs can be matched between the two. The marketplaces do not always line up, however. An event can name a marketplace that the Plugins API does not list, such as a marketplace of plugins that Anthropic publishes.